# Data and testing conventions in the Skills Cookbook

The Skills Cookbook in Anthropic's `anthropics/claude-cookbooks` repository demonstrates document generation with Claude's Skills for intermediate developers and business analysts. Its subject area is Finance & Analytics, with an emphasis on practical business applications. The project's Claude Code guide, `skills/CLAUDE.md`, sets conventions both for the data that enters a notebook and for the tests that a notebook passes before a commit.

On the input side, example datasets live in the `sample_data/` directory and are meant to be realistic financial data. The format depends on the shape of the content: tabular data is stored as CSV, and structured data as JSON. Each file should have headers and proper formatting, and its size should stay reasonable, which the guide puts at less than 100KB. Notebooks reference these files with pandas.

On the output side, a six-item checklist applies before notebook changes are committed. The contributor restarts the kernel, the process that executes the cells, and runs every cell. All file downloads are verified, and the `outputs/` directory is checked for the generated files, which this command lists:

```bash
ls -lh outputs/
```

The files must open correctly in their native apps. The last two items are to update the `skills_cookbook_plan.md` checklist and to test in a fresh virtual environment.